`no_searchable_history` is one of four values of the `recurrence` enum in the claude-for-manufacturing plugin's supplier-caused flag contract, alongside `first_occurrence`, `recurrence_prior_capa_held` and `recurrence_prior_capa_failed`. On receiving it, the `supplier-quote-request` skill degrades rather than blocking and states that history could not be searched. The contract says that this value is never to be read as a first occurrence.

```yaml
recurrence: no_searchable_history
```